**`low` effort on Claude Fable 5.1 versus smaller models**

`low` is the lowest of Claude Fable 5.1's effort levels, the setting that trades off intelligence, latency and cost. At this level the model is often competitive with Claude Opus and Claude Sonnet models on cost per task while scoring higher. For that reason, Claude Fable 5.1 at `low` deserves a place in the comparison wherever you would otherwise run a smaller model at a higher effort level.